The gateway CA key and the JWT signing key are stored in `state/openshell/pki` in the openshell-policy design (`anthropics/claude-quickstarts`), and the NVIDIA OpenShell gateway holds them. They can mint client certificates and forge a sandbox's identity, and with that identity its log stream and proposals. Neither key ever reaches a sandbox. Nothing needs the CA key after `make pki` has run, so the architecture document says to move it off the host.